An `ArgumentError` raised while trying to stream a Claude API response from Ruby has a known cause to check: the code may be asking the `create` method to stream. The Ruby SDK rejects `client.messages.create(..., stream: true)` with exactly that error. To fix it, drop the flag and switch the call to `client.messages.stream`.

```ruby
# client.messages.create(..., stream: true) raises ArgumentError
stream = client.messages.stream(
  model: :"claude-opus-5-6",
  max_tokens: 64000,
  messages: [{ role: "user", content: "Write a haiku" }]
)
stream.text.each { |text| print(text) }
```